# Reviewer's briefing: tool overrides in `anthropic_beta_bedrock_agent`

**Scope.** This briefing is for people who review Terraform that uses `anthropic_beta_bedrock_agent`, the Anthropic Terraform provider's resource for a Managed Agents agent on Amazon Bedrock. The provider is in public beta, and breaking changes may require configuration updates. The focus is `tools.agent_toolset_20260401.configs`, the list of per-tool overrides, and three of its entries: `grep`, `read` and `web_fetch`.

**Valid attribute names.** A `grep` or `read` entry has a two-attribute schema made up of `enabled` and `permission_policy`. A `web_fetch` entry has those two plus four more, for six in total. The additions are `allowed_domains`, `blocked_domains`, `max_content_tokens` and `url_sources`. Every one of these attributes is optional, so a short entry is not a sign of a mistake. A domain list on `grep` or `read`, however, is not part of the schema.

**Availability.** Read the per-tool `enabled` Boolean before drawing conclusions from `default_config`, the block of defaults for the whole toolset. On all three tools, `enabled` says whether Claude has the tool available, and the per-tool value wins over the default.

**Approval.** Whether a tool call goes through automatically or needs confirmation is set by `permission_policy`. On `grep`, `read` and `web_fetch` alike, its optional nested attributes are named `always_allow`, `always_ask` and `auto`.

```terraform
configs = [
  { grep = { permission_policy = { auto = {} } } },
  { read = { enabled = false } },
  { web_fetch = { enabled = true } },
]
```

In this list, `grep` receives the `auto` policy, `read` is switched off, and `web_fetch` is switched on regardless of the toolset default.